Not serving Claude to customers at all? The regular setup on Claude Platform is your path. Customer traffic running on some other platform? Look at availability first. Already passing the safeguards on to customers and wanting them for employees too? Then create or link an internal organization for staff use. These are the routes into Enterprise Frontier Safeguards (EFS), which is in beta.